Someone who wants to build or revise a professional PowerPoint deck without leaving Claude can add a marketplace plugin made for that job. The plugin is Plus AI MCP, and it works through Plus AI, which its Claude marketplace listing characterizes as an AI agent plus a set of tools aimed at people who make presentations professionally. Both creating new decks and editing existing ones are in scope.